A consultant is setting up tagging for a client that uses Claude through Google Cloud (Anthropic managed). He knows the short path for changing a workspace, but he does not know what has to come in front of it on Google's host.

For Google Cloud (Anthropic managed), the Update Workspace endpoint is called at this URL:

```
POST https://claude.googleapis.com/v1/projects/$ANTHROPIC_GOOGLE_CLOUD_PROJECT/locations/global/claudeOrganization/invoke/v1/organizations/workspaces/$WORKSPACE_ID
```

Read from left to right, the URL starts with the host `claude.googleapis.com`. Next comes `/v1/projects/` with the project in `$ANTHROPIC_GOOGLE_CLOUD_PROJECT`, then the location `/locations/global`, then `/claudeOrganization/invoke`. The usual Claude API path, `/v1/organizations/workspaces/{workspace_id}`, follows at the end, which means that `/v1/` appears twice in the full address.

He fills in two variables, the client's project and the ID of the Workspace to change, and sends his `tags` in the JSON body as string key-value pairs whose keys do not begin with `anthropic`.